**A shared rule that matched nothing outside its own repository**

Raj wrote `"src/**"` in his company's shared review rules and saw no effect in any product repository. In a Claude Approvals organization policy, the `.claude/approvals.yml` kept in the config repository `claude-config`, a pattern without a prefix matches in the config repository alone. To reach other repositories, each `paths` pattern starts with `org:` and a repository name or wildcard.

| Pattern | Matches |
| :- | :- |
| `"org:**"` | Every file of every repository |
| `"org:web-*/src/**"` | The top-level `src` folder of repositories whose names start with `web-` |
| `"org:**/.claude/**"` | A `.claude` folder at any depth, in every repository |
| `"!org:sandbox/**"` | Excludes the `sandbox` repository from this rule |
| `"src/**"` | The `src` folder of the config repository alone |

Raj only meant the web repositories, so he writes `"org:web-*/src/**"`. The rule applies only where the Claude GitHub App is installed.